Some setup work has to be finished before Mei types her first prompt into Claude Code, and she also wants it repeated whenever she edits her extension's code mid-session.

The `session.start` event covers both moments. Mei's extension is a Claude Code mod, a plugin with JavaScript or TypeScript event handlers called hooks, available in v2.1.287 or later. A `session.start` hook runs when the session starts, before the first prompt, and it runs again each time the mod reloads. She places the setup in that hook, inside the `register` function that her code file exports:

```javascript
export function register(on) {
  on('session.start', async ($, e, next) => {
    // setup goes here
    return next(e)
  })
}
```

Here `$` is the mods API, `e` is the event, and `next` passes the event onward. Returning `next(e)` lets the session start as usual.